`GET /v1/sessions/{sid}/threads/{tid}/events` lists the events of one thread in a Claude Managed Agents (beta) session, and `GET /v1/sessions/{sid}/threads/{tid}/stream` streams them. A thread is the context-isolated event stream in which a single agent of a multiagent session runs. In the Python SDK, both operations take the thread ID first and the session ID as a keyword argument:

```python
client.beta.sessions.threads.events.list(thread_id, session_id=session_id)
client.beta.sessions.threads.events.stream(thread_id, session_id=session_id)
```